**`tools` in the Create Agent response on Amazon Bedrock**

`tools` lists the tool configurations of a Claude Managed Agents agent on Amazon Bedrock (beta), with every default filled in. In a sample Create Agent response, both `agent_toolset_20260401` and `mcp_toolset` have a `configs` array and a `default_config` containing `enabled` and `permission_policy`. The `mcp_toolset` entry adds `mcp_server_name`, which matches the `name` of an `aws_agentcore_gateway` entry in `mcp_servers`.

```json
{
  "configs": [],
  "default_config": {
    "enabled": true,
    "permission_policy": {"type": "always_ask"}
  },
  "mcp_server_name": "example-mcp",
  "type": "mcp_toolset"
}
```